The founder of a small software agency keeps a notebook of feature ideas. Each one stalls somewhere between the first sketch and tested, documented code, and she wonders whether anyone has automated that whole path.

Michael Carpenter of Twilio did so for Twilio development with the Feature Factory, which he built with Claude Code. It takes a brainstormed idea and runs it through a pipeline of specialized subagents, agents that each cover one stage of the work. The stages are architect, spec, test generation, development, review and documentation. What comes out is specs, tests, working code and documentation.

The Feature Factory is also described as self-learning. Carpenter told Anthropic that the pipeline is the simplest view of it, and that "the real leverage is that the system learns as it goes."